**Include completed (Claude Code Desktop scheduled tasks)**

**Include completed** is an option on the **Scheduled tasks** page of Claude Code Desktop, reached by clicking the sort icon above the task list. Select it when a local one-time task, meaning a task set for a single run, has already run and isn't shown on the page. The page opens from **Scheduled** in the **Code** tab's sidebar, or from **Routines** under the earlier name.